What comes next when a lookup by Slack workspace ID and Slack channel ID finds nothing? For a Slack Enterprise Grid, the first move is to search again under the Grid's ID. Otherwise, or if that search also fails, set up the channel. Setup assigns the `slch_` ID that an update to Claude's settings in that channel needs. The lookup is the `slack_channels.list` method of the Claude Tag API, which is in beta and open to Claude Enterprise organizations only.